"This review applied the repository's review instructions (REVIEW.md) from its default branch, which is not protected against direct pushes." is one of the messages that a **Claude Code Review** check run can carry about `REVIEW.md`, the file holding a repository's review instructions for Claude Code's Code Review. It means the review read the root `REVIEW.md` file only. Any `REVIEW.md` files in subdirectories were not read for that review of the pull request.